# The retirement of Claude Haiku 4.5 from the Claude model selector

The model selector is the control in the Claude apps where a person chooses which model answers. Its list changed on October 29, 2026, when Anthropic took Claude Haiku 4.5 out of it for people on the Free, Pro, and Max plans. The removal covered three places: chat, Claude Cowork, and Claude Design. It also reached Claude Desktop and Claude Mobile, so people on those plans lost the option in the desktop and mobile apps as well.

Claude Haiku 5.5 took the place of the older model. From October 29, 2026, it was the replacement for Haiku 4.5 in chat, Claude Cowork, and Claude Design on those three plans.

Two dates mark the change. Anthropic announced it on October 15, 2026, and it took effect two weeks later, on October 29, 2026.

People who had Haiku 4.5 as their selected model were moved by Claude to Haiku 5.5 when the removal happened. A Pro subscriber who had been using Haiku 4.5 in chat, for example, was switched to Haiku 5.5.

The removal had a defined scope. It applied only to the Free, Pro, and Max plans in chat, Claude Cowork, and Claude Design, and it left Haiku 4.5 untouched in Claude Code, on Team and Enterprise plans, and on Claude Platform (API).